"Human should handle" is the task category that Claude Academy's course AI Fluency for Small Businesses reserves for high-stakes decisions, emotionally sensitive situations and complex judgment. Resolving a complaint, negotiating a contract and handling a service failure are its examples. Learners use it when sorting repetitive tasks by AI-appropriateness, alongside the categories "AI can handle" and "AI can assist, human decides".